Full Protocol Mode is option 2 of the clinical-trial-protocol-skill in the anthropics/life-sciences repository. It executes Steps 0-5 sequentially until the workflow is complete. First the skill has Claude check for existing waypoints, the files in which progress is saved. If waypoints exist, the run resumes from the last completed step. If there are none, it starts from Step 0.